**Q: Command to generate the eval report with the claude-api skill? Do I `cd` into the skill folder first?**

Stay in your project. The script paths are relative to the skill's base directory, while the flow path `.claude/hillclimb/<flow>/` is relative to your project, so spell out the base directory:

```bash
R="<base directory>/shared/evals/report"
B="$R/build-report.mjs"; [ -f "$B" ] || B="$R/build-report-lite.mjs"
node "$B" .claude/hillclimb/<flow>/
```

Replace `<base directory>` with the "Base directory for this skill" shown when the skill loaded, and `<flow>` with your flow's directory name. The second line picks the full builder, `build-report.mjs`, if it exists in the skill directory and falls back to `build-report-lite.mjs` otherwise. `bun` works in place of `node`.